**Which Claude Desktop key controls server-side Auto mode checks?**

An administrator looking for the setting for server-side Auto mode checks in Claude Desktop finds it under one of two names, depending on how configuration is delivered. In JSON for a local file or a bootstrap server, it is a true-or-false member of the `inference` object:

```json
{
  "inference": {
    "autoModeServerChecks": true
  }
}
```

For MDM deployment by plist or registry, the equivalent key is `inferenceGatewayAutoModeServerChecks`. Claude Desktop added this boolean in the 2026-11-03 release, v4.16336.0.